October 2023 is when Zoom's verification token was deprecated, so a Zoom app checks a deauthorization webhook's signature with the secret token instead. Signature verification is one of two duties that the zoom-oauth skill of the Zoom plugin in anthropics/knowledge-work-plugins lists as requirements. The other is deleting all user data associated with the removal. Both apply when an app receives `app_deauthorized`, the event Zoom sends after a user removes the app.